# Drafting mockups with the `/design` command

Claude Code distinguishes between building a page and drawing one. An ordinary artifact is a live, interactive web page published from the session to claude.ai. When the goal is instead a mockup of a user interface, a flow of screens, a landing page, or a poster, the tool to reach for is `/design`.

The command takes a brief, a short statement of what should be drawn:

```text
/design a settings screen for a mobile banking app
```

From the brief, Claude drafts the design as artboards placed together on one canvas. It then publishes the canvas as a Claude Design artifact.

Several conditions apply. The command needs Claude Code v2.1.265 or later and a session where artifacts are available, which means a Pro, Max, Ultra, Team, or Enterprise plan. Because `/design` starts the Claude Design template, Team and Enterprise organizations need that template turned on, and Enterprise members with custom roles need a role that includes it.

Review happens in a desktop browser. After opening the published artifact, you can select an element on an artboard and change it directly, and the edit saves automatically. Each artboard can be exported as PNG or PDF.

The canvas follows the same editing pattern as every template-based artifact started from Claude Code. The link Claude gives you opens that template's editor on claude.ai, where you make changes by hand. The other route is to stay in the Claude Code session and keep asking Claude for changes.